**Two gateway settings that would skip review**

The reviewer of an agent's access proposals can be bypassed from the NVIDIA OpenShell gateway, either by a policy applied gateway-wide or by setting `proposal_approval_mode=auto`. The openshell-policy reference for Claude Managed Agents in claude-quickstarts names this among the things it does not cover, since none of its parts looks at those settings again later. The place where it does set them is `stack/openshell-settings.sh`.